**Q: I'm brand new to this and starting from an empty project. Is there something in the commerce-builder plugin that sets up a first agent for me, and does it ask anything before it builds?**

Use `/scaffold-commerce-agent`, one of the four commands in commerce-builder, the Claude Code plugin in Anthropic's anthropics/commerce-agents repository. It does ask first: it interviews you about your stack and plays the plan back to you. Then it scaffolds a shopping agent (the customer-facing one), a merchant agent (the one staff use for the back office), or both, on the repository's reference packages. The backend methods it creates are stubs, and wiring them is your next step.